A law firm signs in to its Claude gateway through the operating system's Microsoft Entra broker. A few Macs lack Company Portal, which that flow uses on macOS, and Fatima has been fixing them one ticket at a time.

Claude Desktop on 3P offers `browserFallback`, a boolean in the `inferenceGatewayOidc` object. With the broker flow (`inferenceGatewayOidcAuthFlow` set to `broker`), it lets sign-in continue in the system browser if the OS broker is missing or reports a fault.

Before setting it to `true`, Fatima registers the redirect URIs of both flows, broker and browser, and leaves `resource` unset. She should also know two consequences. After a fallback, the app stores any refresh token that the identity provider returns. A Conditional Access policy that checks the device can refuse the browser sign-in, so the fallback may not get those users in.